**Which beta header covers session inspection and usage tracking for Managed Agents? I figured observability would need a separate flag.**

The header is the one for Managed Agents itself: `managed-agents-2026-04-01`. Inspecting sessions and reading their usage totals are part of Claude Managed Agents, so they carry the same beta status as the rest of the product. Two platforms support it, the Claude API and Claude Platform on AWS, and it is a beta feature on both. Neither platform offers it as generally available, so plan for beta status whichever of the two you build on.

```
managed-agents-2026-04-01
```